Each time a session of her deployment-automation agent is flagged on self-hosted Claude Managed Agents, a DevOps engineer copies the details into a coding assistant and writes out instructions for a fix by hand.

Risk detection can prepare that request. In a finding, which is one risky act in a session, she looks under **Fix with Claude Code** and uses **Open in**. It sends a prompt for the fix either to Claude Code in the terminal or to Claude Desktop. The prompt asks Claude Code to:

1. confirm the finding,
2. propose the smallest change, and
3. wait for her approval.

Two kinds of fix come without a prompt: those that change a memory and those that pause an agent. For a recommendation such as editing or removing a memory, she uses the fix's link to the page where the change is made.